**When a message to Claude cuts a search short (TypeScript Agent SDK)**

Sending Claude a message can stop a `Glob` or `Grep` search, leaving results that might be missing entries. An app on the TypeScript Agent SDK can detect this when it runs Claude Code v2.1.354 or later. Both `GlobOutput` and `GrepOutput` flag the situation by setting the optional field `stoppedByMessage` to `true`.

```typescript
function mayBeIncomplete(output: { stoppedByMessage?: boolean }) {
  return output.stoppedByMessage === true;
}
```